**String mistakes that get a skill list refused (Claude Agent SDK)**

Stray spaces around a name, two names joined by a comma in one string, parentheses, control characters, an empty string, a lone `*`, and an ending such as `:*` all keep an entry from being an exact skill name. In the Claude Agent SDK, any of these makes `query()` refuse the list of Agent Skills you allowed Claude to invoke. The refusal applies from TypeScript Agent SDK 0.3.221 and Python Agent SDK 0.2.129 onward. The list in question is the value of the `skills` option.

```typescript
// TypeScript
const rejected = { skills: ["pdf,docx"] };     // contains a comma
const accepted = { skills: ["pdf", "docx"] };  // one exact name per entry
```